`client.init()` in Zoom Meeting SDK Web Component View receives five top-level options in the example from the Zoom plugin's `zoom-meeting-sdk-web` skill. `zoomAppRoot` is the DOM element that hosts the meeting. The others are `language`, `patchJsMedia`, `leaveOnPageUnload` and `customize`, the last of which holds video settings.

```ts
await client.init({
  zoomAppRoot: document.getElementById('meetingSDKElement')!,
  language: 'en-US',
  patchJsMedia: true,
  leaveOnPageUnload: true,
  customize: {
    video: { isResizable: true, popper: { disableDraggable: false } },
  },
});
```